# Who writes which egress rule for an MCP tunnel on Kubernetes

Outbound rules for the Claude Enterprise MCP tunnel stack come from two authors. The Helm chart can produce a policy for the tunnel pods, and the cluster operator writes the rest by hand.

**The chart's part.** Setting `networkPolicy.egress.enabled: true` in `values.yaml` limits what the tunnel pods can connect to. The limit depends on the cluster: it takes effect only when the network plugin enforces NetworkPolicy.

The list `networkPolicy.egress.mcpServers` decides which MCP servers the policy allows. Consider a release whose namespace also hosts a calendar server. With the list empty, all pods in that namespace are allowed, so the calendar server needs no entry. Later, the team routes to an inventory server elsewhere and adds it as the first entry. That entry ends the namespace default, and the calendar server now needs its own entry. The working rule is to list every server that you route to, wherever it runs.

**The operator's part.** A cluster with default-deny egress also needs rules for the chart's other pods. You write these yourself and match on the `app.kubernetes.io/component` label.

| Destination | `setup` | `cert-renew` |
| --- | --- | --- |
| DNS | Allow | Allow |
| Kubernetes API server | Allow | Allow |
| `api.anthropic.com` on port 443, or your forward proxy | Allow one of the two | Not needed |

Only `setup` needs the third row, so in a cluster behind a forward proxy its rule can name the proxy in place of `api.anthropic.com`.